**What should I have ready before configuring OAuth sign-in over an MCP tunnel in Claude Enterprise?**

Gather three things first:

- **A working tunnel.** It must be running, set up with either Helm or Docker Compose, and already have a route to the MCP server. You need to be able to edit its configuration.
- **Someone with the right role.** An Owner or Primary Owner has to add the connector for the MCP server, so line that person up if you hold neither role.
- **The authorization server's metadata.** The authorization server is your identity provider, and it usually publishes this document at `/.well-known/oauth-authorization-server` or `/.well-known/openid-configuration`.